`tool_use_id` is the field that ties a `tool_result` block, the application's answer to a tool call, to the `tool_use` block that requested it in the Claude API. In parallel tool use, where Claude makes several calls in one turn, each `tool_use` block gets exactly one `tool_result`, and all of them travel together in the next user message. The rule holds for concurrent, sequential and mixed execution.

```json
{
  "role": "user",
  "content": [
    {"type": "tool_result", "tool_use_id": "toolu_01", "content": "San Francisco: 68°F, partly cloudy"},
    {"type": "tool_result", "tool_use_id": "toolu_02", "content": "2:30 PM PST"}
  ]
}
```